**Which workshops did Anthropic staff run at Code with Claude London: Extended?**

The schedule for 20 May 2026 included these Anthropic-led workshops, with times in British Summer Time:

- "How we Claude Code," led by Arnaud Doko, 10:00–10:45
- "Ship your first Managed Agent," led by Isabella He, 11:00–11:45
- "Agents that remember," led by Kevin Chen, 12:00–12:45
- "Agent Battle: Mine the most diamonds in 45 minutes," led by Ben Lehrburger, 15:00–15:45

Each of these four sessions was scheduled for 45 minutes.